A request that succeeds in one Claude Tag channel can be refused in a newly created one when the receiving system accepts only an exact list of agent subjects from identity tokens. Such a list can live in a trust policy, attribute condition, IAM grant, VPC Service Controls rule, gateway, or authorization server, and an unlisted agent stays refused until someone adds it. With federated agent access, Claude shows this as a 401 or 403 from the gateway or a Google API, or, for an AWS role, Google Cloud identity, or authorization server, as `injection failed`.